Choosing the Claude model or models, defining test cases with their inputs and expected outputs, importing prompts from `prompts.py`, and deciding the format and location of results all happen in one file when evaluating Anthropic's Text-to-SQL with Claude cookbook with Promptfoo. These jobs belong to the Providers, Tests, Prompts and Output sections respectively. The file is `promptfooconfig.yaml`, which the evaluation README in the claude-cookbooks repository calls "the heart of our evaluation setup."